**The 13 `status` values, grouped by `rating`**

`status` explains why a control in Claude Compliance API Security posture results got its result, and every status maps to exactly one `rating`.

| `rating` | `status` values |
| --- | --- |
| `passed` (six) | `passed`, `matches_profile`, `exceeds_baseline`, `failed_check_accepted_risk`, `attested_completed`, `attested_accepted_risk` |
| `failed` (two) | `failed`, `review` |
| `not_attested` (two) | `not_attested`, `attestation_not_enabled` |
| `descriptive` (three) | `descriptive`, `not_applicable`, `not_evaluated` |

The list is open to additions. Count a control with an unrecognized `status` by its `rating`, and treat an unrecognized `rating` as not Passed.